**The `tool` type of `tool_choice`**

In the Claude Messages API, a `tool_choice` with type `tool` takes a `name` and obliges Claude to call that tool.

```json
{"type": "tool", "name": "send_email"}
```

Given a request that also defines `get_order_info` and `create_invoice`, this value disallows calls to both of them, and it disallows responding without a tool call. Claude Opus 5 is one model that accepts it. The type returns a 400 error on Claude Fable 5.2 and 5.1, Mythos 5.2 and 5.1, Opus 5.6 and 5.5, and Sonnet 5.6 and 5.5, regardless of thinking settings.